**Expiry math after a token refresh: from send or from receive?**

*Storing refreshed Linked billing tokens. I add `expires_in` to the time the response arrived. Correct?*

Start the clock when you sent the refresh request, not when the answer came back. A successful Linked billing refresh (Claude Platform OAuth, beta) returns two lifetimes: `expires_in` for the customer's access token and `refresh_token_expires_in` for the refresh token. Add each to the send time. In Python with `httpx2`, where `TOKEN_URL` is `https://auth.claude.com/v1/oauth/token` and `request` is the refresh body:

```python
issued_at = int(time.time())
response = httpx2.post(TOKEN_URL, json=request)
body = response.json()
expires_at = issued_at + body["expires_in"]
refresh_expires_at = issued_at + body["refresh_token_expires_in"]
```

Both results are Unix seconds. The snippet omits timeouts and error handling, which a real refresh needs.